A developer at a property management company wants an assistant that drafts lease renewals, and before writing code she needs to know which objects she has to create and which ones exist only at runtime. Claude Managed Agents is built around four core concepts. The Agent, at `/v1/agents`, holds the configuration: model, system prompt, tools, MCP servers and skills. The Session, at `/v1/sessions`, is a stateful interaction with that agent. The Environment, at `/v1/environments`, is a template for provisioning containers. The Container is the isolated compute instance where tools execute, and it has no API endpoint of its own. Her integration plan therefore lists three endpoints. The container appears in her design as the workspace provisioned from the environment template, which the agent acts on through tool calls.